**Q: What would make me test more items for a given control?**

Five factors increase the sample size for a SOX control test, according to the audit-support skill in Anthropic's finance plugin:

- The account or process carries higher inherent risk.
- The control is the sole control addressing a significant risk, so there is no redundancy.
- A control deficiency was identified in a prior period.
- The control is new and was not tested in prior periods.
- The external auditor relies on management's testing.

The skill lists these factors alongside its sample size table, which is organized by control frequency and by low, moderate or high risk. A newly introduced control that the external auditor plans to rely on, for example, meets two of the five.